Halfway to the train station, a frontend lead named Chen realizes that one of the background tasks Claude Code is running on her desktop is working through a directory she meant to delete. Going back to the office to cancel it would cost her the train.

Her session has Remote Control on, which links claude.ai/code and the Claude app to a Claude Code session running on her machine. When she connects from her phone, the device shows any subagents and workflows that the session already has running in the background, even though she started them earlier from the terminal.

She finds the unwanted task in the Claude app and stops it there. Claude Code then stops that task on her machine, where the work was actually executing. This depends on the desktop staying on and the `claude` process still running.